**Annotated listing: per-branch prompts in a hierarchical Claude ticket classifier (Python)**

A hierarchical ticket router on the Claude API uses one classifier to pick a broad category and a sub-classifier per category to refine it. This Python listing lays out a two-level tree and gives each branch its own guidance. The guidance strings are illustrative.

```python
TREE = {
    "Technical Issues": ["Software Installation", "Hardware Troubleshooting",
                         "Network Connectivity"],
    "Billing Questions": ["Invoice Clarification", "Payment Processing",
                          "Refund Requests"],
    "General Inquiries": ["Product Information", "Order Status",
                          "Partnership Opportunities"],
}

BRANCH_GUIDANCE = {
    "Technical Issues": "Identify which component is failing.",
    "Billing Questions": "Ignore all customer emotions. Focus only on analyzing "
                         "the intent of the customer's request and what information "
                         "the customer might be asking for.",
    "General Inquiries": "Identify the information the customer wants.",
}


def sub_prompt(category, ticket_contents):
    intents = ", ".join(TREE[category])
    return (f"Choose one intent: {intents}.\n{BRANCH_GUIDANCE[category]}\n"
            f"Ticket: {ticket_contents}\nEnclose the intent in <intent> tags.")
```

**`TREE`.** The keys are the top-level classifier's choices. A ticket about a dropped connection goes to "Technical Issues," where the sub-classifier narrows it to Network Connectivity.

**`BRANCH_GUIDANCE`.** This dictionary holds the main advantage of the design. Since every parent path can have a different prompt, classification becomes more targeted and context-specific, which can lead to better accuracy and more nuanced handling. The drawback is that multiple classifiers can add latency.

**The billing entry.** When customers express dissatisfaction, Claude might put the emotion ahead of the underlying problem. The fix is to direct Claude on when to prioritize sentiment and when not to. This hypothetical team placed such a direction in its billing prompt.